doca-bf3-deployment is a skill in the NVIDIA DOCA plugin listed in the Claude marketplace. Its subject is day-1 platform bring-up of BlueField-3, abbreviated BF3, by way of the classic RShim/BFB path. BFB is a BlueField bundle. One part of that path is pushing the bundle to the DPU over RShim, which is done from the host with `bfb-install`.